**Q: We can only set up a couple of connectors this week. Which ones improve which tasks in Anthropic's knowledge-work engineering plugin?**

In the engineering plugin from anthropics/knowledge-work-plugins, each task works standalone and gains from particular connectors, the links to a team's external tools. Standup updates benefit from source control, project tracker and chat. Code review uses source control to pull PRs automatically. Debug sessions use monitoring to pull logs and metrics. Architecture decisions use a knowledge base to find prior ADRs, the plugin's format for architecture decisions. Incident response draws on monitoring, incident management and chat. Deploy checklists are enhanced by CI/CD and source control. Source control appears for three of the six tasks, while monitoring and chat each appear for two.